**Three steps between Claude's tool call and its next reply**

Getting a tool's output back to Claude through the Messages API takes three steps:

1. Read which tool was called, with what input and under which identifier. These are the `name`, `input` and `id` of the `tool_use` block.
2. Execute the tool with that name in your code base.
3. Send a new request with two more messages. The first has the role `assistant` and repeats the response's `content` without edits. The second has the role `user` and answers every `tool_use` block with its own `tool_result`.

This is how client tools, the ones your code runs, are handled.